**The cert on our first Compose host matches the corrected tunnel domain. That covers the other hosts too, right?**

Check them all. When a Docker Compose install of a Claude Enterprise MCP tunnel uses your own server certificate, the domain check in a domain or ID correction extends to every host. In addition to checking the certificate against the correct domain, run this in the deployment directory on each host:

```bash
sudo openssl x509 -in data/tls.crt -noout -ext subjectAltName
```

The output shows the names in that host's certificate. Compare them with the correct domain, which an Owner reads on the correct tunnel's page in claude.ai. If a check fails, renew your server certificate for that domain before you go on to correct added hosts and apply the change.